**Glossary: the event types you meet when a Managed Agents session has an outcome**

Outcomes are a beta feature of Claude Managed Agents (beta header `managed-agents-2026-04-01`). An outcome describes the desired result and supplies a rubric, and a grader checks the agent's work against that rubric. These event types appear on the session's event stream.

**`user.define_outcome`.** Sent by the client to begin an outcome. The session echoes it on receipt with a `processed_at` timestamp and an `outcome_id`, spelled `outcomeId` in Java, `outcomeID` in PHP and `OutcomeID` in C# and Go.

**`agent.*`.** The family that includes messages and tool use. These events show the agent advancing toward the outcome.

**`span.outcome_evaluation_*`.** The family that reports the number of iteration loops and the grader's feedback process. Only outcome-oriented sessions emit it. Each of its three members has an `outcome_id` field with a value like `outc_01a...`.

**`span.outcome_evaluation_start`.** Emitted once the grader starts evaluating one iteration loop. Its `iteration` field counts revisions from zero: the first evaluation is `0`, and the re-evaluation after the first revision is `1`.

```json
{
  "type": "span.outcome_evaluation_start",
  "id": "sevt_01def...",
  "outcome_id": "outc_01a...",
  "iteration": 0,
  "processed_at": "2026-03-25T14:01:45Z"
}
```

**`span.outcome_evaluation_ongoing`.** A heartbeat sent while grading is under way. It tells you that the grader is working and nothing more, because the grader's internal reasoning is opaque.

**`span.outcome_evaluation_end`.** Closes an evaluation cycle, either because the grader finished with one iteration or because the session was interrupted while an outcome was active. `result` holds the verdict and `explanation` holds the grader's text. `usage` holds four token counts: `input_tokens`, `output_tokens`, `cache_creation_input_tokens` and `cache_read_input_tokens`.